**As far as I know, `messages` only takes user and assistant turns, so new instructions mean rewriting my prompt from the top and losing cache hits. Still true on Claude Opus 4.8?**

That stopped being true on May 28, 2026, when mid-conversation system messages launched on the Claude Platform. On Claude Opus 4.8, a Messages API request could carry entries with `role: "system"` inside the `messages` array, positioned after a user turn. No beta header was required.

The purpose was the case you describe: instructions that change during a long-running session could be delivered this way while preserving prompt cache hits. One condition applied. These messages were subject to placement rules, so they couldn't go at arbitrary positions in the array.